Someone who wants to look up government contracts, see which awards have been made, or search for vendors without leaving Claude can find an integration for that in the Claude marketplace. The integration covers government procurement and spending data and runs those searches from within Claude itself. Its name is GovTribe, and its marketplace page offers it through an "Add to Claude" link.